A marketing coordinator at a coffee roaster has an Instagram post that works in English, and the company now wants a version for customers who read Arabic. Translating the words is only part of the job: the text runs the other way, and the tone still has to match the company's written style guide.

The plugin Instagram Posts Skills - Automations.app, listed in the Claude marketplace, includes a skill named `instagram-brand-voice-localization` for this kind of work. According to the plugin's listing, the skill adapts static Instagram post text and graphics to five things: a documented brand voice, audience language, regional context, reading direction and cultural nuances. For the coordinator, the style guide is the documented brand voice, and the right-to-left layout is a matter of reading direction. The described scope is static posts, and it takes in the graphics as well as the wording.